Claude Platform OAuth is what Sign in with Claude (beta) is built on. Every sign-in is an OpenID Connect (OIDC) authorization code flow with Proof Key for Code Exchange (PKCE). Anthropic acts as the OpenID provider in that flow. The developer's app sends the user to Claude, gets back a code, and exchanges the code for a signed ID token.